Safeguard refusals occur when the safety classifiers that Claude Haiku 5.5 runs decline a request. The Messages API reports the outcome through the stop reason. Claude Haiku 5.5 has no server-side fallback, so the application's own code must handle the result. Adding that handling is part of migrating to Claude Haiku 5.5 from any earlier Haiku model. The value to check for:

```text
stop_reason: "refusal"
```